"AI capabilities and limitations" is a course on Claude Academy that takes about 3.5 hours and includes one quiz. Its aim is to give learners an accurate mental model of what large language models can and cannot do. The topics it covers are next-token prediction, knowledge, working memory, steerability and context limits. With that model in hand, a learner can better judge whether to trust an AI system's next output and how to fix the last one.